An agent helping a developer write Claude API code has two ways to consult the live docs on platform.claude.com: calling documentation tools in its session, or downloading pages by URL. The first is recommended. The tools in question belong to the Claude Platform docs MCP server, and there are four of them: `get_api_endpoint`, `get_navigation`, `get_doc` and `search_docs`. Downloading by URL is the backup plan, for sessions without those tools or after a failed tool call.